# Worked Example: Following "/weather San Francisco" Through a Zoom Chatbot Server

The Team Chat webhook guide in the partner-built Zoom plugin for Claude illustrates webhooks with a weather bot. Here that request is traced through the guide's basic handler.

**The user acts.** Someone types "/weather San Francisco" in Zoom Team Chat. Zoom sends an HTTP POST to the Bot Endpoint URL, the address configured for the bot.

**The headers arrive.** Like every such webhook, this one carries a signature for verification, a Unix timestamp and a JSON content type:

```javascript
{
  'x-zm-signature': 'v0=abc123...',
  'x-zm-request-timestamp': '1234567890',
  'content-type': 'application/json'
}
```

**The body arrives.** It is JSON with two parts: `event` names the event type, and `payload` is an object of event-specific data such as `accountId`, `toJid` and `cmd`. For this request, `cmd` holds the text typed after the slash command:

```javascript
{
  "event": "bot_notification",
  "payload": {
    "accountId": "...",
    "toJid": "...",
    "cmd": "San Francisco"
  }
}
```

**The route runs.** The handler is an `app.post('/webhook', ...)` route, and its first step is to verify the signature. The guide calls this check critical, since an unverified endpoint accepts fake webhooks from anyone, which could trigger unauthorized actions, cause denial-of-service attacks or expose sensitive data. Next the route extracts `event` and `payload` from `req.body`. A `switch` on the event then chooses among handlers for `endpoint.url_validation`, `bot_installed`, `bot_notification`, `interactive_message_actions` and `app_deauthorized`. This request goes to the `bot_notification` handler.

**The bot answers.** The server calls a weather API and sends a chatbot message back with the weather data.